For a tournament final, a sports statistics site wants its match-recap agent to run uncapped, then go back to the usual spending limit. The developer once stripped the cap from a single session, couldn't restore it, and fears a repeat.

In Claude Managed Agents (beta), that one-way rule covers a session's budget only. A deployment's budget can be cleared with `"budget": null` and set again later, so the developer updates the deployment before the final and restores the `budget` object afterward. Each change affects only sessions started after it.

The null value is written as follows:

| SDK or tool | Form |
| --- | --- |
| Python | `budget=None` |
| TypeScript | `budget: null` |
| Ruby | `budget: nil` |
| Go | `Budget: param.NullStruct[anthropic.BetaManagedAgentsBudgetLimitParam]()` |
| Java | `.budget(Optional.empty())` |
| C# | `Budget = null` |
| PHP | `requestOptions: ['extraBodyParams' => ['budget' => null]]` |
| Rust | `.budget(Nullable::Null)` |
| CLI | `--budget null` |